**A pairing session: shipping an update to a Managed Agents skill (Python)**

Priya had revised the instructions in her team's custom skill and asked Marco how to release the change. Her Managed Agents agent was defined with the Python SDK's beta client:

```python
agent = client.beta.agents.create(
    name="Financial Agent",
    model="claude-opus-5-6",
    system="You are a financial analysis agent.",
    skills=[
        {"type": "anthropic", "skill_id": "xlsx"},
        {"type": "custom", "skill_id": "skill_abc123", "version": "latest"},
    ]
)
```

"Do I post to `/v1/skills` again?" she asked.

"That call makes a new skill," Marco said. "Yours already exists in the Skills API, so you want `POST /v1/skills/{id}/versions`, with `skill_abc123` as the ID. The operation is called Create Version."

"How do I confirm that the version was added?"

"Keep the path and change the method. `/v1/skills/{id}/versions` is the collection of that skill's versions. `POST` adds to it, and `GET` lists what is in it. That second operation is List Versions."

Priya pointed at the `version` field. "What can go here?"

"Either `"latest"` or a specific version number. The field is optional, and omitting it gives you `"latest"`. If you want a fixed version, list the versions first and choose one."

"Why do the two `skill_id` values look so different?"

"They are different kinds of skill. An entry with `type` set to `"anthropic"` uses the skill's name, such as `"xlsx"`. An entry with `type` set to `"custom"` uses the skill ID from the Skills API, such as `"skill_abc123"`. Both kinds accept `version`."